Failed calls to Claude in a car-wash booking assistant all land in the log as "something went wrong." The owner wants to know whether the server answered with a refusal or never answered at all.

The Anthropic Python SDK separates those cases by exception class. Connection failures and 4xx or 5xx responses both raise subclasses of `anthropic.APIError`. `APIConnectionError` means the SDK couldn't reach the Claude API or the request timed out. `APIStatusError` means the API did reply, with an error response. Catching the two separately labels each failure, and the base class covers both when one handler is enough.

```python
import anthropic

client = anthropic.Anthropic()
try:
    client.messages.create(
        max_tokens=1024,
        messages=[{"role": "user", "content": "Book a wash for Friday."}],
        model="claude-opus-5-6",
    )
except anthropic.APIConnectionError:
    print("unreachable or timed out")
except anthropic.APIStatusError:
    print("API returned an error response")
```